scANVI query mapping is the scArches (single-cell architecture surgery) workflow for transferring cell type labels from a reference to a query dataset, as laid out in the scvi-tools skill of Anthropic's bio-research plugin. The reference must be a scANVI model trained with labels. The workflow prepares the query with `prepare_query_anndata`, creates the query model with `load_query_data`, and fine-tunes with `max_epochs=100` and zero weight decay.

```python
scvi.model.SCANVI.prepare_query_anndata(adata_query, reference_scanvi)

query_scanvi = scvi.model.SCANVI.load_query_data(
    adata_query,
    reference_scanvi
)

query_scanvi.train(
    max_epochs=100,
    plan_kwargs={"weight_decay": 0.0}
)
```